A staff engineer is weighing whether people approving an agent's commands by hand would spot a dangerous one, or whether an automated check would do better. He wants measured numbers.

Auto mode in Claude Code addresses this question. In auto mode, a separate model checks higher-risk actions before they run. Anthropic compared it with human review in a study of 1,053 paid testers working in a test environment, where dangerous commands were injected. The people caught 13.6% of the injected dangerous commands. Auto mode blocked 89% of the same commands.

Those figures come from Anthropic's own study and from a test environment. Anthropic also states the limit directly: auto mode reduces risk but doesn't eliminate it.